**Q: Why would our KMS get called just because Anthropic reads data it already stores for us?**

Under customer-managed encryption keys (CMEK), Anthropic encrypts your stored data with data keys, and your own key wraps (encrypts) those data keys. Your key stays in your key management service (KMS), so Anthropic has to ask the KMS to do the work on its behalf. To write or read stored data, it requests a wrap or an unwrap of a data key. Each request goes out to your KMS and comes back, and that round trip can add a little latency to reads and writes of stored data.